**`skipMcpDiscovery` on an `addPlugins` entry**

`skipMcpDiscovery` is a setting on a single folder's entry in the `addPlugins` list that the TypeScript Agent SDK passes to `reloadPlugins()` to load plugin folders into a running session. Setting it keeps that plugin's MCP servers from connecting. An entry without it gets the default behavior, in which Claude Code connects the added plugin's MCP servers as it loads the folder. `addPlugins` itself requires Agent SDK v0.3.301 or later and Claude Code v2.1.301 or later.